**Getting a long story draft to pause in time**

A game studio generates branching quest scripts overnight with `claude-sonnet-5-5` on Claude Models on Google Cloud (Anthropic managed). Its developer wrote a script that restarts cut-off drafts from scratch, and wants them continued instead.

Resumable Messages (beta) fits: a paused turn can return a resumption token, which a later request sends to carry on. This platform needs one extra setting, because a request there can end after 30 minutes without a token, while the default server timeout is 60 minutes. Send the `resumption-2026-10-08` beta header and set this top-level field in the request body to an integer from 15 to 29:

```json
{
  "server_timeout_minutes": 25
}
```

The field shortens how long the API works on one request, so the turn can pause before the 30-minute mark. With Resumable Messages enabled, reaching the timeout gives a 200 response with `stop_reason: "server_timeout"`. If that response has a token, resume from it.